**`description` checklist for a Managed Agents custom tool**

The `description` of a custom tool, a user-defined operation your code executes for a Claude Managed Agents (beta) agent, should address four topics:

- What the tool does.
- When to use it, and when not to.
- What each parameter means and how it affects the tool's behavior.
- Any important caveats or limitations.

A line such as "Get current weather for a location" handles the first topic only, so the other three still need sentences of their own.